The ip-legal portfolio skill in Anthropic's claude-for-legal repository tracks domains alongside trademarks, patents and copyrights. It says domains renew annually or for multiple years, depending on the registrar. The typical sequence after a missed renewal is a 30-day grace period, then a redemption period of about 30 days at a high fee, and then the domain drops. The skill warns that a domain that expires can be sniped within the hour.